**One of our runs needs a different system prompt than the rest. With Claude Managed Agents, am I stuck creating a second agent or editing the shared one?**

Neither is necessary. In Managed Agents (reached through `client.beta()` in the Anthropic Java SDK), the model, system prompt and tools are set on the agent object, but a session can override them. To do that, use the `agent_with_overrides` form of the session's `agent` parameter when creating the session.

The override applies to that session only, so it suits a one-off variation like yours. It also does not remove the need for an agent: a session always requires one that already exists, and in Java that agent is created with `client.beta().agents().create()`.